**New to this and a bit nervous. If I turn on computer use in Claude Desktop, can Claude just start opening whatever app it likes?**

No, you get asked first. In the Code tab, the first time Claude needs a particular app, a prompt appears in your session with two choices: **Allow for this session** or **Deny**. That prompt also tells you the level of control Claude gets for the app: view only, click only, or full access. Apps with broad reach, such as terminals, Finder or File Explorer, and System Settings or Settings, come with an extra warning so you know what approval grants. Read those carefully, because computer use runs on your actual desktop with access to whatever you approve, unlike Claude Code's sandboxed Bash tool.